# Design note: the reach of deny rules in Claude Code

Several Claude Code deny rules cover more than the literal text suggests. Four cases are worth knowing when writing a permissions policy.

**MCP servers with overlapping names.** Suppose two MCP servers are called `reports` and `reports__v2`. A deny or ask rule written as `mcp__reports` sweeps in all tools of `reports__v2` as well, and `mcp__reports__v2` does likewise. Targeting only `reports` takes one `mcp__reports__<tool>` rule for each tool, unless you rename a server.

**Cowork's substitute tools.** In the Claude Desktop app, Cowork has its own shell and fetch tools, `mcp__workspace__bash` and `mcp__workspace__web_fetch`. A deny rule naming the whole `Bash` or `WebFetch` tool extends to them, which lets a managed `Bash` deny rule shut off shell commands in Cowork. The block is reported as `Permission to use mcp__workspace__bash has been denied.` The reverse is not true for approvals: allowing `Bash` grants nothing to `mcp__workspace__bash`.

**Symlinked directories.** `Cd` rules govern the user's `/cd` command. Denying `Cd(<path-pattern>)` makes Claude Code examine each spelling of the destination, symlink hops included, so a target that resolves to the denied path is blocked too. Denying plain `Cd` turns `/cd` off altogether.

**Subagents.** Claude starts subagents with the Agent tool. A deny rule such as `Agent(Plan)` or `Agent(my-custom-agent)` affects just the subagent with that name. Dropping the name and denying `Agent` prevents Claude from using the tool to launch built-in or custom subagents.